Twelve recorded chats from a fantasy-football advisor have been boiled down into a regression suite, and the developer wants it checked in so a shared build server can run it nightly.

Those chats were request captures for diagnosing preserved thinking, the Claude API check on models such as Claude Fable 5.2 that ties each `thinking` block to the `system` prompt, `tools` and messages before it. Captures hold end users' conversations unredacted, because the check compares bytes. An eval set derived from them falls under the same rule as the captures: it is never committed.

The build server needs a second look too. The diagnostic scripts, `drop_block_probe.py` (replays requests against the Claude API) and `prefix_diff.py` (compares consecutive request bodies), both work on the captures. They should run only on a machine that may hold that user data.